**Which Claude models can take a 2000×1500 image at full size?**

A 2000×1500 photo costs 72 × 54 = 3,888 visual tokens, counting one token for each 28×28 pixel patch. To process it unshrunk, a Claude model needs room for a 2,000 px side and for that many tokens. Limits of 2,576 px per side and 4,784 tokens allow it, and those belong to the high-resolution tier. Limits of 1,568 px per side and 1,568 tokens rule it out on both counts, so a model on the standard tier downsizes the photo first.